**What `reload cert failed` says about the certificate being served**

`reload cert failed` in the `mcp-proxy` log of a Claude Enterprise MCP tunnel, with no reload after it, means that the proxy still serves the old certificate. Correct the files. A log without any failure is a separate case: if `TLS certificate reloaded` is also missing, and you didn't use `mv` or `install` on Docker Compose, the proxy didn't see the files. Check that you wrote them to this install.